Two days before investor meetings, a payments startup founder wants to see how a well-known company in his field compares with listed rivals, and he wants his slides checked for mistakes. The Financial Analysis plugin in the Claude marketplace lists example prompts for both needs. For Comps Analysis, short for comparable company analysis, the listing suggests:

"Run a comparable company analysis for Stripe against public fintech peers"

For Deck Review, it suggests:

"Review this pitch deck for errors, inconsistencies, and missing data"

The comps prompt names a target company and the peer group to measure it against. The deck prompt spells out three things to look for: errors, inconsistencies and missing data. After choosing Add to Claude on the plugin's page, the founder can use these wordings or adapt them.